**Airmail in the Claude marketplace**

Airmail is an email client for macOS, and it is also the name of a plugin listed in the Claude marketplace. The plugin's one-line description reads: "Manage emails, calendars, contacts, and more from Claude using Airmail's MCP server." That MCP server, called Airmail MCP, is the link between Claude and the Airmail application, and it offers Claude a set of named tools.

The connection covers three areas of work. For email, Claude can read, search, compose and organize messages. For scheduling, it can manage calendars and reminders. For people, it can search contacts. The calendar side shows up in the tool list as `list_calendars` and `list_events`. The same list also contains `manage_capabilities`, `start_convo` and `share_icloud`.

Two statements in the Airmail listing describe how data moves, and they belong together. The first concerns the bridge, meaning the connection between Claude and the mail client: "The bridge connects locally to Airmail on your Mac." The second concerns what happens to the results: "Data retrieved by AI tools is processed by your chosen AI provider." A local bridge therefore describes how Airmail is reached. According to the listing, the content that the tools retrieve is still handled by whichever AI provider the user has chosen.